"Hide from your profile" is the option that hides an achievement on a Claude profile. To use it, open your achievements and select "Hide from your profile." Achievements are among the items that other people can see when a Claude profile is public, next to the username, bio, links, collections, and added artifacts. Claude profiles are in beta on Ultra plans and aren't available in Claude Mobile.